Switching to a new laptop, the developer of a hiking-trail guide clones her repository afresh and previews a sync of her Claude Managed Agents files. The plan proposes creating the trail-advisor agent, although it has been running for weeks.

The fresh clone lacks `claude-lock.json`. `ant apply`, part of the `ant` CLI (2.18.0 or later), records each resource's ID in that file, and later runs read it to update the same resources instead of creating duplicates. The first run writes it in the directory where the command is executed, and she never added it to Git.

She copies the file over from the old machine. From now on she runs the command in the repo root and commits the result:

```sh
ant apply agents/trail-advisor.md
git add claude-lock.json
git commit -m "Update claude-lock.json"
```